**De-linking of user IDs in Claude model improvement data**

De-linking is the step in which Anthropic separates a user's data from their user ID, such as their email address. It is automatic, and it takes place before any review of the data. The step applies to people on Claude Free, Pro or Max, including those using Claude Code with such an account, who have allowed their chats or coding sessions to be used to help improve Claude.